A Linux user who works in fullscreen wants copied text to be available for middle-click paste, as she is used to on her desktop. Her list of connectors is also crowded with ones she has never signed in to.

Claude Code 2.1.161 dealt with both. In fullscreen mode, the clipboard uses `wl-copy`, `xclip` or `xsel` on Linux when available. It copies to both the clipboard and the PRIMARY selection, the one used for middle-click paste, so either way of pasting gets the text.

In the same version, the `/mcp` command collapses claude.ai connectors that the user has never signed in to behind a row labeled "Show unused connectors". Those entries stay tucked behind that single row rather than filling the list.